**Decision guide: which `tool_choice` fits a required tool call in the Claude Messages API?**

By default, when tools are provided, Claude decides whether to call one. Forced tool use removes that option, so Claude calls a tool even for a question that it could answer on its own. Three questions settle the setup.

**Does the model accept forcing?** Eight models do not: Claude Opus 5.6, Claude Opus 5.5, Claude Sonnet 5.6, Claude Sonnet 5.5, Claude Fable 5.2, Claude Fable 5.1, Claude Mythos 5.2 and Claude Mythos 5.1. Each returns a 400 error for either forced type, whatever thinking configuration the request uses, so an alternative to forced tool use is required there. Other models accept it, including Claude Opus 5.

**Who chooses the tool?** If your application knows which tool must run, use type `tool` and give its name. If any of the tools will do, use type `any` and let Claude pick. In the Python SDK, with `tools` holding a `get_weather` definition, the named form looks like this:

```python
response = client.messages.create(
    model="claude-opus-5",
    max_tokens=1024,
    tools=tools,
    tool_choice={"type": "tool", "name": "get_weather"},
    messages=[{"role": "user", "content": "What's the weather like in San Francisco?"}],
)
```

**Must the inputs match the schema?** When you need two guarantees, that a tool is called and that its inputs conform to your schema, pair `any` with strict tool use by setting `strict: true` on your tool definitions.

The parameter's spelling depends on the SDK language:

| SDK | Parameter name |
| --- | --- |
| Python | `tool_choice` |
| Java, PHP | `toolChoice` |
| C#, Go | `ToolChoice` |